**Three moments to switch from the Console to the API**

Fetching the eligibility list, marking a matched customer and creating a user profile can each send you to the Claude API while you set up Enterprise Frontier Safeguards (EFS) for customers. For the list, the Claude Console provides no download at all. For marking, use the API if you found the customer on the list and the Console shows no **Eligibility list version** control to record the match. For profile creation, the API is the fix whenever **Add user profile** is absent.